**What is the "backflush check" in Claude for Manufacturing's data-consolidate skill, and when does it run?**

It tests whether the hours in an operation actuals file were posted from the routing's standard rather than measured. Operation actuals are the hours booked against each operation of a production work order, and the `quote-build` skill derives machine hours from them together with routings. The data-consolidate reference file, `join-keys.md`, tells Claude to run the check in code, over every actuals row, after the join. It has two tests: one compares each row against the routing's run standard, and the other compares closed work orders against each other. Rows that trip either test are marked `probable_standard`, and the rest are marked `recorded`.